**The first state a client sees for an MCP task**

A newly returned task usually shows `status: "working"`, but a client cannot count on that, since another starting status is permitted. This initial snapshot, called the seed state, also supplies the `taskId` that the client needs for all follow-up calls: `tasks/get`, `tasks/update` and `tasks/cancel`. The response that delivers the seed state is `CreateTaskResult`, which a server returns in place of a standard result. It is specified in the Model Context Protocol (MCP) Tasks Extension proposal SEP-2663 (created 2026-04-27, Final), a historical record that leaves out post-finalization changes.